No prompt rewrite helps a video-captioning agent on the Claude API pass its five subtitle-conversion tests. The developer has tried every variant she has. Eventually she opens a transcript and sees that the conversion library the task needs was never installed in the test container.

An eval's environment must actually have what the task requires: dependencies, fixtures and reachable services. A case that fails for every variant because a package is missing measures the environment, and says nothing about the model or prompt. She should go through the cases and confirm that each requirement is present and working. One distinction matters while doing so. Some cases include deliberate obstacles, such as a test written to see how the agent copes with an unavailable service, and those stay as designed. The accidental gap, the absent library, is the one to fix.